**Q: I've rephrased my one-line prompt a dozen ways and Claude's replies still aren't usable in my app. Is there some better wording I'm missing?**

Look for missing facts first. What your app gets back from Claude depends mostly on what the prompt puts in, so give Claude the facts it lacks before you rework the wording. In a Claude Academy example for Claude Platform, the task "Write a reminder for this appointment" came with four lines of patient data. The reply contained Markdown, unwanted advice, the treatment name and unfilled blanks. Every fault traced back to something the prompt left out: that the reminder was a text, that nobody checked it, that others could see it, what it should cover, and the practice name and phone number.